When is it safe to hand the keyboard back to the customer? A developer building a chat window for a bicycle shop had been waiting a fixed few seconds after each reply. His Python backend calls Claude on Amazon Bedrock with tools, the functions that Claude can ask his code to run, so some questions take several calls and others take one.

The stop reason gives him a real signal. Each response reports why Claude stopped, in `response["stopReason"]`, and the value `"end_turn"` means that the model finished generating its response. No tool call is being requested, so his code can show the text and exit its loop. He shouldn't treat every exit as this case, though. `"max_tokens"` means that the output limit was hit, and `"stop_sequence"` means that Claude met a stop sequence he provided. Those two also end a loop that continues only on `"tool_use"`.